`.addInterceptor()` in the Anthropic Java SDK and `.middleware()` in the Anthropic Rust SDK each register one middleware per call, so several middleware are added by chaining calls when the client is created. Middleware, also called an interceptor, is code that runs around the SDK's requests. The Go SDK does it differently and passes all of them as arguments to a single option, `option.WithMiddleware`.

```text
Java: .addInterceptor(first).addInterceptor(second)
Rust: .middleware(first).middleware(second)
Go:   option.WithMiddleware(first, second)
```